**Issuer `name` and `subject_claim` in resource ownership**

The issuer entry's `name` and the caller's subject together record who owns a resource on a self-hosted Claude Managed Agents server. The subject is the ID that `subject_claim` selects. When an upgrade from 0.17.0 or earlier requires moving an `http://` issuer to HTTPS, keep the provider, the entry `name`, and the subjects unchanged. Start by checking that every caller has the same subject at the HTTPS address. If any subject differs, stop and follow the documentation in the new release's archive.